**How to get checkout integration code from Pine Labs Payments Assistant**

Developers integrating Pine Labs are one of the audiences for Pine Labs Payments Assistant, a Claude marketplace plugin, alongside merchants and finance and operations teams. These steps describe the developer workflow.

1. **Connect the plugin.** Add it to Claude and sign in with your Pine Labs credentials. Access uses OAuth, and Claude can see data only for the accounts that you authorise.

2. **Confirm that your stack is covered.** The stack is the framework your project is built on. The plugin generates Pine Labs checkout integration code for six of them: Django, Flask, FastAPI, Express, Next.js and Gin.

3. **Let the tools detect the stack.** The integration tools read your project's dependency files to work out which framework is in use.

4. **Ask for the checkout code.** A plain-language request such as "Generate the Pine Labs checkout integration for this project" is the kind of task these tools are meant for.

5. **Pull the API reference.** The plugin draws the right reference from the live OpenAPI specs.

6. **Review before applying.** The code is generated for you to review, and applying it comes after that review.

The plugin's listing names 13 tools in all. Four of them sit outside its payments-data tools:

```
detect_stack
integrate_pinelabs_checkout
get_api_documentation
list_plural_apis
```